Claude Fable 5.1's figure in Anthropic's model comparison on SWE-bench Pro rests on a single run, made on August 26, 2026, at the model's default effort. Counted over the 478 problems of Anthropic's subset that are used for Claude Opus 5.5 comparisons, it solved 92.3%. The cost came to $1.19 USD per solved task. Scores on this subset are not comparable to the benchmark's public leaderboard.